**Fixed policies and server judgment in Claude Managed Agents**

A permission check in Claude Managed Agents has a result and an origin. The result is the string `evaluated_permission` on the tool-use event: `"allow"`, `"ask"` or `"deny"`. The origin is the `type` of the `evaluation` object, which most events include and which names the policy responsible. Sorting events by origin separates policies with a predetermined answer from the one that judges each call.

*Predetermined answers.* With `evaluation: {"type": "always_allow"}` the result is `"allow"` and the call ran. With `evaluation: {"type": "always_ask"}` the result is `"ask"` and the call is waiting for your approval.

*Judged calls.* Under `auto`, the server assesses the individual call and writes its determination into a nested object, `evaluation.evaluated_permission`. The `type` of that object never disagrees with the top-level string, and for `ask` and `deny` it carries a `reason_code` as well.

- `{"type": "auto", "evaluated_permission": {"type": "allow"}}`: judged safe, and the call ran.
- `{"type": "auto", "evaluated_permission": {"type": "ask", "reason_code": "indeterminate"}}`: no determination, so the call is held for your approval, as it would be under `always_ask`.
- `{"type": "auto", "evaluated_permission": {"type": "deny", "reason_code": "high_risk"}}`: judged high-risk and refused.
- `{"type": "auto", "evaluated_permission": {"type": "deny", "reason_code": "indeterminate"}}`: no determination, and the call was refused without being held. An organization that is out of credits or at a spend limit is one example of when this occurs.

An `"allow"` therefore has two possible origins, and so does an `"ask"`; the top-level string alone cannot tell them apart. Custom tools, which your application executes, need one adjustment: on `agent.custom_tool_use`, `"allow"` hands the call to you and is no evidence that it ran.